Live match commentary on an amateur football league's site is written by Claude and shown as it is produced. The developer wants each commentary's Claude API identifier in the logs, and looks for it on the finished message without success.

With `client.messages.stream()` in the Anthropic TypeScript SDK (`@anthropic-ai/sdk`), the request ID belongs to the stream object. A message built from a stream carries no `_request_id`, unlike the result of a non-streaming `client.messages.create()`. The property to read is `stream.request_id`, and there are two places to read it: inside a `text` event handler while output is arriving, or once `await stream.finalMessage()` has resolved. This is the ID to include when reporting the request to Anthropic.

```typescript
const stream = client.messages.stream({
  max_tokens: 1024,
  messages: [{ role: "user", content: "Commentate on the second-half goal" }],
  model: "claude-opus-5-6"
});
const message = await stream.finalMessage();
console.log(stream.request_id);
```